**Q: I run a small online shop, and a friend told me I can just add the Ploy plugin to Claude and start working on my site right away, with no separate account. Is that how it goes?**

Not quite. Ploy's Claude marketplace listing tells you to connect your Ploy account to get started, so adding the plugin to Claude is not the whole setup. Ploy is an AI marketing platform, and the listing names three purposes for using it in Claude: building and improving your website, growing the site's traffic, and turning more of its visitors into customers. For a shop owner, that means connecting the Ploy account first and then working on the site with Ploy through Claude.